While designing a local database that mirrors employees' Claude caps, a backend developer at a bike-share operator has to choose the table's natural key, and her first draft uses the employee ID alone. The Spend Limits API for Claude Enterprise defines identity differently: a spend limit is identified by its `(scope, period)` pair. The `scope` says whom the limit covers, for example `{"type": "user", "user_id": "user_01AbCdEfGh"}`. The `period` is the recurring window over which the limit is enforced and after which spend resets. Her key should therefore include both parts. Only `monthly` is supported, but `period` is to be treated as an open set. The same pair governs writes: `POST /v1/organizations/spend_limits` is an upsert keyed on `(scope, period)`, so setting a limit for a user and period that already has one overwrites it in place.